Rosa is tidying the codebase of a municipal recycling-rules helper. A linter she wrote flags every request that sets a fixed reasoning allowance as outdated, including the ones that go to Claude Haiku 4.5. She plans to replace them all with adaptive thinking.

Those Haiku requests have to stay as they are for as long as they need thinking on that model. The fixed allowance is extended thinking (thinking type `"enabled"` with `budget_tokens`). It is deprecated, yet it is the only thinking type on Claude Haiku 4.5 and Claude Opus 4.5, neither of which has adaptive thinking. The same goes for Claude Sonnet 4.5, Claude Opus 4.1, Claude Opus 4 and Claude Sonnet 4 on platforms that still serve them.

Rosa's linter should exempt those six models. Using adaptive thinking would mean moving to a model that supports it, such as Claude Sonnet 4.6.